An audiobook company produces long narration scripts with a Go worker, which fails with `streaming is required for operations that may take longer than 10 minutes`. The developer gave the context a 30-minute deadline through `context.WithTimeout`, yet the error persists.

A context timeout has no effect on this check in the Anthropic Go SDK, which rejects non-streaming Messages requests whose `MaxTokens` suggests more than 10 minutes. Two changes do work. The recommended one is to stream the response with `client.Messages.NewStreaming()`. The other is to pass `option.WithRequestTimeout()` directly to the client or the request:

```go
client := anthropic.NewClient(option.WithRequestTimeout(30*time.Minute))
```

Any non-zero value suppresses the error, so the number should be chosen to be long enough for the response. This route has caveats. An idle connection can still drop, and the default HTTP client still waits at most 10 minutes for response headers.